Python code can retire a tool mid-conversation while resending the same tool list, so the Claude prompt cache keeps hitting. Below, `tools` still declares `get_weather`, and a `role: "system"` message placed after the user turn names it by reference. The call goes to `claude-opus-5-6` with the `inline-tools-2026-09-15` beta, and the reply is read from `response.content`. The block that performs the withdrawal is `tool_removal`, from the Messages API's beta mid-conversation tool changes.

```python
client = anthropic.Anthropic()

tools = [{
    "name": "get_weather",
    "description": "Get the current weather for a location.",
    "input_schema": {
        "type": "object",
        "properties": {"location": {"type": "string", "description": "City name"}},
        "required": ["location"],
    },
}]

messages = [
    {"role": "user", "content": "Say OK."},
    {"role": "system", "content": [{
        "type": "tool_removal",
        "tool": {"type": "tool_reference", "name": "get_weather"},
    }]},
]

response = client.beta.messages.create(
    model="claude-opus-5-6",
    max_tokens=1024,
    betas=["inline-tools-2026-09-15"],
    tools=tools,
    messages=messages,
)

for block in response.content:
    if block.type == "text":
        print(block.text)
```